Once a support operation has 20+ intent categories, asking Claude to choose among all of them in one prompt may require so many examples that the prompt becomes hard to manage. The decision can be split into stages instead. Arrange the intents as a tree, then build classifiers for each level so that a ticket moves from a broad label to a finer one. This staged design is called cascading routing over a taxonomic hierarchy.